**First time with the Python computer toolset. How do I show a person what Claude is about to type before it happens?**

Write a `confirm` function and pass it to your driver. In the Claude Python SDK's beta computer toolset, it receives a `BetaComputerConfirmContext`: `context.member` is the tool's name, and `context.input.to_dict()` gives the input.

```python
from anthropic.tools.computer import BetaComputerConfirmContext

ASK_FIRST = {"type", "key", "hold_key"}


def confirm(context: BetaComputerConfirmContext) -> bool:
    if context.member not in ASK_FIRST:
        return True
    detail = shown(context.input.to_dict())
    return ask_user(f'Allow the "{context.member}" tool with this input?\n{detail}')


desktop = MyDesktop(display, confirm=confirm)
```

`MyDesktop` is your driver class, `ask_user()` is your own prompt function, and `shown()` is a helper in your code that prepares the input for display. Note the early `return True`: a tool missing from `ASK_FIRST` runs with no question asked, even one that you add later.